**Is the role map the final deliverable of Claude Academy's "AI Fluency for Creative Work"? I thought I was finished once I'd made it.**

The role map is one ingredient, and the course continues past it. The culminating artifact of "AI Fluency for Creative Work" is your personal AI use policy. The final lesson assembles that policy from four things you built earlier in the course: the articulation, the lens analyses, the decision memo and the role map. The role map comes from lesson 7, "AI roles as Delegation outcomes", where you match your AI touchpoints to the roles No AI, Consultant, Tool Builder, Co-Creator and Medium. Keep all four pieces for the final lesson.